Prohibitions four through seven of Rule 206(4)-1(a), the Marketing Rule's general prohibitions, appear in the Claude for Financial Advisors SEC compliance checklist (rules as of July 2026) as follows. Number four is discussing potential benefits without fair and balanced treatment of material risks or limitations. Number five is referencing specific investment advice in a manner that is not fair and balanced, such as cherry-picked winners. Number six is including or excluding performance results, or presenting time periods, in a manner that is not fair and balanced. Number seven is content that is otherwise materially misleading.